Telling a user that their session went idle and paging on-call staff about a failed vault credential refresh are different jobs, yet both can start from a verified Claude Managed Agents webhook event. The idle case retrieves the session by `data.session_id`, while the failure case passes `data.vault_credential_id` to an alert. A Python handler picks the branch by switching on `event.data.type`; `notify_user` and `alert_oncall` below are application-defined.

```python
data = event.data
match data.type:
    case "vault_credential.refresh_failed":
        alert_oncall(data.vault_credential_id)
    case "session.status_idled":
        notify_user(client.beta.sessions.retrieve(data.session_id))
```